The deprecation and retirement statuses that Anthropic publishes for Claude models, along with their dates, hold on the Claude API, Claude Platform on AWS, Claude Models on Google Cloud (Anthropic managed) and Microsoft Foundry. Two platforms fall outside them. Amazon Bedrock sets its own schedule, and so does Claude Models on Google Cloud (Google managed). Claude Sonnet 4.5 is an example: it was retired on Nov 30, 2026, yet Bedrock's `bedrock-runtime` still serves it.